**Department-based roles in Claude Enterprise**

Department-based roles are a pattern for Claude Enterprise role-based permissions in which custom roles map to departments. For example, "Engineering" has chat, Cowork, Claude Code, and code execution; "Research" has chat, web search, memory, and projects; and "Business" has chat, web search, and projects only. Each department's group of members is then assigned to its corresponding role.